Guessing at a top-level parameter name got a sailing-weather chatbot's developer nowhere. She wants to decide what the Claude API does when reasoning from Claude Sonnet 5.5 no longer matches an edited conversation.

That mismatch is a failed prefix check, the test that models with preserved thinking apply to thinking blocks sent back to them. The control is `prefix_mismatch_behavior`, and it sits inside `thinking`, at `thinking.block_binding.prefix_mismatch_behavior`:

```python
thinking={
    "type": "adaptive",
    "block_binding": {"prefix_mismatch_behavior": "error"},
},
betas=["thinking-binding-controls-2026-08-01"],
```

The setting is a beta feature, added by the header `thinking-binding-controls-2026-08-01`, which the Python SDK takes in `betas` on `client.beta.messages.create`. One trap applies on every model: a request that carries the setting while thinking is off, meaning `"disabled"` or `"between_tools"`, gets a 400 error. Her code must leave it out of those requests.